**Q: CI passed on my anthropic-sdk-php branch, so calling `json_validate()` must be fine, yes?**

No. The Anthropic SDK for PHP supports PHP 8.1, but its CI runs PHP 8.3, so a passing run doesn't show that the code works on 8.1. The repository's REVIEW.md tells reviewers to report as Important a call to a function added after PHP 8.1, and `json_validate()` is one of its named examples:

```
ini_parse_quantity()
json_validate()
str_increment()
mb_str_pad()
array_find()
array_any()
```

These six are examples, introduced with "such as". The rule covers any function added after PHP 8.1.